**carta-audit**

The `carta-audit` skill belongs to the Carta Investors plugin on the Claude marketplace and deals with fund audit documents on Carta. It serves either an auditor or a GP (general partner). Requests to start or set up an audit trigger it, for example "start my audit" or "which funds can I audit". So do requests to download, export or zip a fund's audit documents.